**Q: Our service calls several different Claude models, and I figured I'd add task budgets once in the shared request wrapper so that every call gets one. Reasonable?**

Not as a blanket setting. Task budgets, the token budgets that Claude can see and pace itself against, are not available on every current model. Confirm support for each model your wrapper calls before wiring the feature in, and apply it only where it is supported.

Two more conditions affect the design. Task budgets are a beta feature of the Claude API, and they come with a streaming requirement, so check how any non-streaming calls in your wrapper are affected. The wrapper should also set the budget once, on a task's first request, because a mid-task change invalidates the cache.